Some Workday sessions in Claude offer tools yet lack `ListMcpResourcesTool` and `ReadMcpResourceTool`, which leaves them unable to read MCP (Model Context Protocol) resources. The Sana from Workday plugin names a preferred substitute for such sessions, the pair `list_workday_plugin_skills` and `get_workday_plugin_skill`. Claude receives this instruction from the skill written for the case, `workday-tools-only`.